**Reaching a Claude Code session from Telegram**

Someone who wants to talk to a Claude Code session through Telegram needs a bot that passes messages in both directions. An MCP server does this job: it signs in to Telegram as the bot, relays anything sent to the bot into the session, and equips Claude with reply, react and edit tools. Anthropic ships this server as a channel plugin in its anthropics/claude-plugins-official repository, under the name `telegram@claude-plugins-official`.